A hobby forum uses the Claude API to decide whether a post is spam. The classifier scores well on the team's test set, and the lead developer wonders how much of that score needs any reading of the posts at all.

A trivial baseline answers this. A no-op baseline makes no attempt at the task, and a majority-class baseline always returns the most common label. Either one tests the eval for annotation artifacts, which are surface patterns that give answers away: question length, keywords or option order.

The developer runs such a baseline through the same grader as the real classifier and compares its score with chance. If it lands well above chance, the eval is partly measuring the artifact instead of the ability to solve the task, and the classifier's high score overstates what it shows about spotting spam.